**When exactly does the Anthropic SDK read my SPIFFE token? Only at startup?**

No, it gets a current one for each token exchange. In Workload Identity Federation, the SDK trades the workload's JWT-SVID (its signed SPIFFE identity token) for an Anthropic access token, and it collects the JWT-SVID anew every time it does so.

How it collects the token depends on the mode. In file mode, the SDK rereads the path in `ANTHROPIC_IDENTITY_TOKEN_FILE` on every exchange, so whatever spiffe-helper rotated in most recently is what gets used. In token provider mode, the SDK calls your provider before each exchange, and the provider fetches a fresh JWT-SVID from the SPIRE Agent socket, so the workload presents an unexpired SVID.